**Credentials for List Plugin Marketplaces**

List Plugin Marketplaces (`GET /v1/organizations/plugin_marketplaces`), in the Plugins API for Claude Enterprise organizations, can take its key as a bearer token:

```bash
-H "Authorization: Bearer $ANTHROPIC_API_KEY"
```

The endpoint accepts two kinds of key. One is an Admin API key with either the `read:plugins` scope or the `read:org_audit` scope. The other is a Compliance Access Key with the `read:compliance_org_data` scope, and that scope is accepted only while the Compliance API is enabled.